**Reading or changing one service account in the Claude API**

When the goal is to inspect or modify a single service account, its identifier goes at the end of the URL, giving `/v1/organizations/service_accounts/{service_account_id}`. Changes are sent to that path with **POST**, while retrieval uses **GET** on it. Authorization for both comes from an OAuth access token that holds the `org:admin` scope, as Admin API keys are refused. These are the Update Service Account and Get Service Account endpoints of the Claude API's beta organization reference.